**What arguments does `validate_repository` take? I have a feature branch with new plugins and want it checked before merging.**

It takes two. In the Claude Enterprise Plugins API, `repository_url` is required and must be the `https://` URL of a public repository on github.com. `ref` is optional and accepts a branch name or a full 40-character commit SHA. Put your branch name in `ref`, as in this Python SDK call:

```python
client = anthropic.Anthropic()

report = client.organization.plugin_marketplaces.validate_repository(
    repository_url="https://github.com/example-org/claude-plugins",
    ref="release-candidate",
)
```

Don't skip `ref` for this job. When it is omitted or `null`, validation reads the branch a synchronization would read, usually the repository's default branch, and your unmerged work goes unchecked.